Narrow failure conditions have their own named types in the Anthropic Python SDK. Spend and ramp limits are covered by `EnforcedSpendLimitReachedError`, `ContractSpendLimitReachedError` and `RampLimitExceededError`. Other conditions appear as `StorageNotReadyError`, `RequestBodyTooLargeAfterDecodingError`, `SandboxEgressRestrictedError`, `SkillNameTakenError`, `CMEKKeyDisabledError`, `ClaudeCodeVersionTooOldError`, `OrganizationOnHoldError` and `InferenceGeoRequiredError`. Every one has a companion `...ErrorDetails` type, such as `StorageNotReadyErrorDetails`, and both halves of a pair are imported from `anthropic.types`.

```python
from anthropic.types import (
    EnforcedSpendLimitReachedError,
    EnforcedSpendLimitReachedErrorDetails,
)
```